Finding the parts of a project's prompts and request code that target another Claude model can be handed to Claude Code. The Claude API skill bundled with it reads both kinds of material and lists the mismatches. Start Claude Code and invoke the skill's `prompt-audit` command:

```text
$ claude
> /claude-api prompt-audit
```